**Protected package manager, build and tooling files in Claude Code**

Claude Code's protected files, whose writes follow a separate rule in each permission mode (for example, prompted in `acceptEdits` and denied in `dontAsk`), include this configuration:

* `.npmrc`, `.yarnrc`, `.yarnrc.yml`, `.pnp.cjs`, `.pnp.js`, `.pnp.loader.mjs`, `.pnp.data.json`, `.pnpmfile.cjs`, `bunfig.toml`, `.bunfig.toml`
* `.bazelrc`, `.bazelversion`, `.bazeliskrc`
* `.pre-commit-config.yaml`, `lefthook.yml`, `lefthook.yaml`, `.lefthook.yml`, `.lefthook.yaml`
* `gradle-wrapper.properties`, `maven-wrapper.properties`
* `.ripgreprc`, `pyrightconfig.json`